Hotel staff want to ask Claude, in the Claude app, to load the new breakfast menu onto 12 lobby and restaurant screens. Each screen takes about a minute through the hotel's remote MCP server, so the job overruns the app's limit of four minutes per tool call for remote servers on the web and desktop.

The solution is to split the job into several shorter tool calls. Each call stops before four minutes are up, tells Claude what's left, and skips finished work. In the MCP Python SDK, with the hotel's own helper functions:

```python
@mcp.tool()
async def update_screens(menu: str) -> str:
    """Load a menu onto the 12 screens, three per call."""
    todo = await screens_without(menu)  # skip finished screens
    for screen in todo[:3]:  # about three minutes
        await load_menu(menu, screen)
    left = len(todo[3:])
    if left:
        return f"{left} of 12 screens still need the menu. Call this tool again to continue."
    return "All 12 screens have the menu."
```